Both server-side fallback and client-side fallback take care of fallback credit without any token handling in your code. Fallback credit is the Claude Messages API beta (`fallback-credit-2026-07-01`) that lowers the bill when a refused request is retried on another model. Because these two Claude Platform options apply it for you, they are the recommended route when the retry needs no custom logic. Reading the token from `stop_details` and sending it yourself is for applications that write their own retry.